**Claude Desktop on third-party (3P)**

Claude Desktop on third-party, abbreviated 3P, is a way for an organization to run Claude Desktop. It sends model inference through a provider that the organization configures. Anthropic gave this description in its Sep 10, 2026 changelog entry, which announced that admins of Claude Desktop on third-party (3P) can choose how many days idle chat, Cowork and Code sessions stay on people's devices before they are deleted.